The SigV4 service name and the signing region must both be right for Claude Platform on AWS to accept a signed request. The service name is `aws-external-anthropic`, and the region has to equal the region in the endpoint URL. Getting either one wrong leads to the same outcome, a generic signature-rejection error with no specific diagnostic about which value was at fault.